An editor at a gardening magazine is planning next season's articles and needs to learn which phrases readers type into search, along with how interest varies by country and over time. He asks a colleague whether Claude has a plugin with tools for that.

It does: the Ahrefs plugin in the Claude marketplace names keyword research and discovering keyword opportunities among its uses. Its listing shows six Keywords Explorer tools, each starting with `keywords-explorer-`:

- `keywords-explorer-overview`
- `keywords-explorer-matching-terms`
- `keywords-explorer-related-terms`
- `keywords-explorer-search-suggestions`
- `keywords-explorer-volume-by-country`
- `keywords-explorer-volume-history`

Besides the overview tool, three are named for terms and suggestions (matching, related and search suggestions), and two for volume (by country and history). The listing also says Claude combines multiple Ahrefs analyses in a single conversation. The editor gets the plugin by selecting "Add to Claude" on its page.